Vetoing any decision in the Model Context Protocol (MCP) project, acting single-handedly where Core Maintainers must gather several approvals, and naming a successor are powers that belong to one role. In SEP-2148, the Specification Enhancement Proposal titled MCP Contributor Ladder and created 2026-01-15, these three privileges are attached to the Lead Maintainer, the lifetime position reserved for project founders that holds ultimate authority over MCP's direction and governance.